A newsroom's managing editor is surprised that a photo editor can use Claude Cowork and can also change billing settings. The administrator knows the photo editor has several roles but not which one is responsible.

On the Claude Enterprise plan, the "View effective role" modal names the role. It opens from the "⋮" menu on the member's row in Organization settings > Members and lists the member's assigned custom roles. Its Capabilities tab shows each capability with a "Granted by [role name]" label, so Cowork might read "Granted by Developer." Its Permissions tab shows each admin permission area with its effective level (No access, Can view, or Can manage) and the role that grants it, which explains the billing access.

The modal is read-only. To change anything, the administrator edits the roles assigned to the photo editor's groups.